**Q: Does Claude Code tell me about bad config, like telemetry going nowhere or a typo in a gateway policy's effort limit?**

For those two cases, yes. Claude Code 2.1.328 (November 19, 2026) added a check for each.

When an OpenTelemetry exporter has no endpoint and its data would likely be lost, a notice appears in `/status` and in `claude doctor`. Look in either place if you have OpenTelemetry export configured and data isn't arriving.

The second check belongs to the Claude apps gateway. When a policy's `maxEffortLevel` is not a valid effort level, the gateway gives a warning at startup, so watch for it when starting the gateway after you edit a policy.